**Q: What role do I need in the Claude Console to set up workspaces for offering customers zero data retention on Covered Models? Anything else to prepare?**

Sign in to the Claude Console as an organization Admin or Owner. You also need to confirm which of your customers are eligible for zero data retention (ZDR) before you start, because the "Eligible customers" workspace carries requests only for customers you have confirmed, while every other customer's Covered Model requests go through a workspace with 30-day data retention. Accept the Platform Zero Data Retention terms at portal.anthropic.com first. These prerequisites are for the Legacy ZDR setup, which is open only to eligible platforms under terms agreed with Anthropic.